`claude import` behaved differently before Claude Code v2.1.222 when the build had the import flow turned off. Those versions treated the word `import` as a prompt and started an interactive session. They did not print the message that `claude import` "is not yet available in this build", which is what Claude Code v2.1.222 and later show in that situation before exiting with code 1.